A consultant named Tomasz is writing a handover document for a client's Anthropic organization. Before he lists anything about an access role, he needs to know which details Terraform can report for it. In the Anthropic Terraform provider, which is in public beta, the `anthropic_rbac_role` data source returns five read-only attributes for an RBAC (role-based access control) Role: `id`, `display_name`, `source`, `created_at` and `updated_at`. They give the role's ID, its name, whether it is built-in or custom, and when it was created and last updated. Tomasz supplies the required `rbac_role_id` and reads the rest.

```hcl
variable "role_id" {
  type = string
}

data "anthropic_rbac_role" "handover" {
  rbac_role_id = var.role_id
}

output "role_summary" {
  value = {
    id           = data.anthropic_rbac_role.handover.id
    display_name = data.anthropic_rbac_role.handover.display_name
    source       = data.anthropic_rbac_role.handover.source
    created_at   = data.anthropic_rbac_role.handover.created_at
    updated_at   = data.anthropic_rbac_role.handover.updated_at
  }
}
```